**Keyboard shortcuts that Windows was taking**

Beatriz, a web developer on Windows, learned two shortcuts for the Claude Code VS Code extension from an old cheat sheet: Ctrl+Esc and Ctrl+Shift+Esc. Pressing them never reaches Claude, so she has gone back to clicking into the panel with her mouse.

Windows takes both of those key combinations for itself. For that reason, version 2.1.335 (December 3, 2026) changed the Windows shortcuts in the Claude Code VS Code extension:

- **Alt+Y** focuses Claude.
- **Shift+Alt+Y** opens a new tab.

Beatriz presses Alt+Y to move from her code to Claude, and Shift+Alt+Y when she wants a new tab. The change was made to the Windows shortcuts, so she labels the new entries on the team cheat sheet as Windows keys for version 2.1.335.